A site safety officer worries that a stoppage record which says nothing about hazards will be read as harmless. The downtime record contract in Anthropic's claude-for-manufacturing plugin, which governs what `breakdown-diagnosis` hands to `daily-production-report`, treats that gap strictly. If the boolean `safety_flagged` field is absent, the report blocks: it treats the missing flag as unknown and says so, and it never assumes false. A related gap is handled more lightly. When an older version 2 record lacks `safety_reason`, the field explaining which safety trigger applies, the report only degrades. It shows the flag and says that no reason was recorded. The current contract is version 3.